**Our sync script pushes the desired plugin settings for every RBAC Group each night without checking the current state first. Will re-sending a value a group already has cause any change?**

It will not. In the Claude Plugins API, available to Claude Enterprise organizations, Set Plugin Installation Setting (`POST /v1/organizations/plugins/{plugin_id}/installation_settings/{target}`) changes nothing when the value written is one the target already holds of its own. If a group already has its own `required` setting and you write `required` again, nothing happens. The words "of its own" matter, though. If the Plugin is inheriting its marketplace's default, writing that same value to the `organization` target does change something, because it ends the inheritance.